**Checking a tool list before moving calls into code**

An agent that mixes custom tools with browser control, computer control and MCP-provided tools cannot shift all of them into scripts. On the Claude API, tools provided by an MCP connector are unavailable to code callers. So are the browser use toolset, `browser_toolset_20260801`, and the computer use toolset, `computer_toolset_20260801`, because `"direct"` is all that their `allowed_callers` field will take. These are the tool restrictions of programmatic tool calling, which lets Claude invoke tools from the code execution container with tool version `code_execution_20260120` or later.